**Q: I'm new to this. The Claude platform's federation issuer endpoints want an "org:admin" token. Where does one come from?**

There are two sources for the OAuth access token with the `org:admin` scope that the federation issuer endpoints in the Claude platform's beta organization API require. The first is a login command:

```
ant auth login --scope org:admin
```

The second is a workload identity federation (WIF) rule. A token from either source meets the requirement for creating, listing, getting, updating and archiving issuers under `/v1/organizations/federation_issuers`. An Admin API key cannot stand in for the token, because these endpoints do not accept Admin API keys.